**My Claude Code hook only cares about git commands, but a process gets spawned for commands it has no interest in. Can I filter before it runs?**

Use the hook's `if` field. Claude Code 2.1.85, released March 26, 2026, added this conditional field for hooks to filter when they run. It takes permission rule syntax, the same pattern format that Claude Code uses for permission rules. For Bash commands that start with git, the value is:

```
Bash(git *)
```

The release gave the benefit as reduced process spawning overhead, since the filter decides when the hook runs. The field was new in 2.1.85, so check `claude --version` before relying on it in an older install.